**Generating a typed client for the Compliance API. For the transparency log inclusion call, what's required, what's optional, and what gets rejected?**

The beta endpoint `GET /v1/compliance/transparency_log/inclusion`, which returns a Merkle proof for one Access Transparency event, accepts two parameters:

| Parameter | Type | Required |
| --- | --- | --- |
| `leaf_index` | integer, zero or greater | Yes |
| `organization_id` | string | No |

`leaf_index` is the event's position in the log, taken from the `transparency_log_leaf_index` value on the Activity Feed event. Zero is a valid position, so a type that starts at 1 would be too strict. A request with no `leaf_index` gets a `400`, and so does a request whose value is anything other than a non-negative integer, such as `-1` or `4.5`. Endpoints and response shapes can change during the beta.